A test count typed by hand into `test-runs.json` is forbidden when Claude verifies modernized code with the code-modernization plugin for Claude Code. Only files that the verdict script parses for itself contribute to the count, so each test run, and each canary run on deliberately broken code, must leave a result file or raw log behind. Claude does not decide the outcome: fixed rules, recorded in the output, do. These instructions belong to the plugin's `modernize-verify` command.